**If a checkpoint's signature verifies against Anthropic's key, I know it's our organization's log, don't I?**

Not yet. In the Access Transparency transparency log (beta, Compliance API), the signature and the origin line prove separate things. A valid signature from a key in Anthropic's published key fingerprints, which are published outside the API, shows that Anthropic's transparency log service produced the checkpoint.

The tie to your organization comes from the origin, the first line of the signed checkpoint. Your verifier has to compare that line with a string it builds on its own:

```text
axt.anthropic.com/<organization UUID>
```

Take the UUID from the Organization page of the Claude Console (`platform.claude.com/settings/organization`). Don't read the expected origin from an API response, including the `origin` field of `GET /v1/compliance/transparency_log/keys`.